**`post-session` hook and `--push-outcome-on-release` before v2.1.345**

The `post-session` hook of a Claude Code self-hosted runner is where unsaved session work should be saved, and it should do so for every exit reason before runners move to v2.1.345 or later. Runners started with `--push-outcome-on-release` need one more change: each session must get a new disk. Make both adjustments after trying the update on one test runner and before updating the rest. Self-hosted environments are in public beta on Team and Enterprise plans.